**`thread_fingerprint_mismatch` in Message Threads (beta)**

`thread_fingerprint_mismatch` is a 400 `error_code` from message threads, the Claude Messages API beta (header `message-threads-2026-08-12`) that keeps a conversation on the server between requests. Two fixes exist: keep the thread's fixed fields the same across its requests, or start a new thread. A top-level `cache_control` is one such fixed field. On the Claude API, adding or dropping the server-side `fallbacks` field partway through a thread also returns this error, although the value of `fallbacks` may change.